**Q: Suppose a participant ends up needing a drug for their own care that our study doesn't allow. Where in the NIH-FDA protocol format am I asked to say what happens then?**

Section 5.3 Lifestyle Considerations asks for it. In the NIH-FDA Phase 2/3 clinical trial protocol template, which Anthropic includes in the clinical-trial-protocol skill of its anthropics/healthcare repository, that heading carries this instruction: "Describe what action will be taken if prohibited medications, treatments or procedures are indicated for care (e.g., early withdrawal)." The instruction therefore covers treatments and procedures as well as medications. Early withdrawal is given as an example, and the protocol writer describes the action that the particular trial will take.